**Turns that survive a temporary 429**

For subscribers, a Claude Code turn stopped failing outright on a temporary rate-limit response from the server as of version 2.1.199 (July 2, 2026). Claude Code instead retried by itself, using backoff between attempts. This automatic retry was described for one category: transient server rate-limit errors, meaning 429s that have nothing to do with the subscriber's usage limit.